Counting the tokens in a message, working with PDFs, using citations, and referencing an image or PDF by URL all became available to Ruby programs in a single Anthropic SDK release on 2025-04-08. Referencing by URL came through URL source blocks for images and PDFs. All four additions were listed as API features of the Anthropic Ruby SDK alpha numbered 0.1.0-alpha.1.